A garden-irrigation agent loses its server-held conversation seconds after the previous turn, far too soon for a timeout. The logs show that Claude's last reply was a long call to the scheduling tool that ran into `max_tokens` partway through.

That is a known cause with message threads, the beta Messages API feature (header `message-threads-2026-08-12`) in which later requests send only new messages. A continue request returns a 404 with `thread_not_found` when the thread expired, but also when the API didn't store the previous turn. Examples are a turn written by a fallback model and one ending in a tool call cut off by `max_tokens`. It happens too when new messages add something the stored conversation can't take, such as the first image in a conversation that had none.

The error doesn't name the cause. Recovery is a new create request with the full conversation, `system` and `tools`.